"Fully open" is the customization posture in Claude Enterprise under which anyone builds, shares, and installs skills and plugins. Its settings are all sharing on and Publishing set to "Open", so submissions to the organization library can publish without review. Vetting is social rather than procedural, and nothing gates the spread. The posture suits a small or high-trust organization whose members would sanity-check each other's work anyway.